The voice-constant-tone-flexes reference of the Brand Voice plugin gives two worked examples that apply voice constants (fixed brand traits) and tone settings together. A cold outreach email activates Confident, Direct and Approachable, with Medium formality, High energy and Low technical depth. An enterprise proposal activates Data-driven, Confident and Innovative, with High formality, Medium energy and High technical depth.